# Which test catches which limit on MCP-served skills?

A developer who serves skills to Claude from an MCP server with the Skills extension can test by adding the server directly to Claude Code or by adding it as a custom connector. These routes skip some limits, so a skill can load in testing and still exceed them.

Two sets of limits matter:

- **The frontmatter limit.** `SKILL.md` can be up to 1 MB, and its frontmatter is capped at 32 KiB as JSON.
- **The limits on scanned skills**, which cover skills that Anthropic scans. They restrict fetch time, file types, and paths. A path, for example, can have at most 400 bytes and 10 segments, counting the skill's folder, and should use letters, digits, `.`, `-`, and `_`.

| Test route | What is skipped |
|---|---|
| Server added directly to Claude Code, such as with `claude mcp add` | The 32 KiB frontmatter limit and the limits on scanned skills |
| Custom connector, without Enterprise security scanning | The limits on scanned skills |
| Custom connector in an Enterprise organization with security scanning on | The limits on scanned skills are not skipped |

Use the direct route to see which list entries Claude Code drops and which checks fail. It needs Claude Code v2.1.331 or later. Substitute your server's URL:

```bash
claude mcp add --transport http docs https://mcp.example.com/mcp
claude --debug=mcp
```

Use the custom connector route to see the skill load in a Claude chat.

Whichever you choose, check both sets of limits yourself. This matters for a directory connector, because Anthropic scans its skills.